# Design note: progress display for long reasoning

**Problem.** Our assistant streams answers from the Claude Messages API. On hard questions, users look at an empty pane while Claude thinks. We want to show activity without showing the reasoning.

**Choice.** We will use thinking titles, a beta feature that streams brief status lines about Claude's current work, enabled with `thinking.display` set to `"titles"` and the header `thinking-display-titles-2026-12-01`. Our situation matches the intended use: streamed responses, a silent wait, and a wish for a status line. A summary of the thinking would be the choice if we wanted to expose the reasoning, and progress updates would be the choice if we cared only about notes between tool calls.

**Interface states.**

- *Before any title:* a spinner of our own. A thinking block may produce many titles or zero, so the spinner can't depend on one arriving.
- *After a title:* the newest title as the status text.
- *During a quiet period:* no stall warning and no cancellation based on title silence. Titles can cease while the reasoning is still going. To keep the display moving, we will add an estimated token count to the same stream.

**Conversation state.** Thinking blocks holding titles go back to the API exactly as received, under the ordinary rules for returning thinking blocks.

**Budget.** We plan for no savings from this display mode, because billing covers the full thinking tokens even though only titles are shown.